**Why does a click input have a `text` field? And what do I do when there's no coordinate? I'm writing `left_click` for Claude computer use in TypeScript.**

On a click, `input.text` names a modifier key to hold down, such as `"shift"`. When present, `input.coordinate` is an `[x, y]` pair. When it is `null` or `undefined`, click wherever the cursor currently sits. In a driver built on `BetaAbstractComputerToolset20260801`, the beta computer toolset class in the TypeScript SDK, the method looks like this:

```typescript
protected override async left_click(
  ctx: BetaToolsetCallContext,
  input: BetaComputerLeftClickInput
): Promise<void> {
  await this.display.click(input.coordinate, input.text);
}
```

You don't need to build a result. With nothing returned, Claude reads the confirmation "Clicked." Make sure that your own `display.click` wrapper handles the missing-coordinate case.